A gcloud access token, a project in `ANTHROPIC_GOOGLE_CLOUD_PROJECT` and a workspace in `ANTHROPIC_GOOGLE_CLOUD_WORKSPACE_ID` are the inputs for viewing Managed Agents (beta) deployments through Google Cloud. Project and workspace go into the URL, the token goes into the `Authorization` header, and the call adds version `2026-10-21` and beta `managed-agents-2026-04-01`. The result is the List Deployments request for Google Cloud (Anthropic managed).

```bash
curl https://claude.googleapis.com/v1/projects/$ANTHROPIC_GOOGLE_CLOUD_PROJECT/locations/global/workspaces/$ANTHROPIC_GOOGLE_CLOUD_WORKSPACE_ID/invoke/v1/deployments \
    -H "Authorization: Bearer $(gcloud auth application-default print-access-token)" \
    -H 'anthropic-version: 2026-10-21' \
    -H 'anthropic-beta: managed-agents-2026-04-01'
```